Stop sequences and beta headers are two request-level Messages API options that an app cannot set through Claude for Foundation Models. This beta Swift package lets Apple's `LanguageModelSession` use Claude as a server-side language model, and it passes along only what Apple's Foundation Models provider protocol can represent. That protocol has a counterpart for neither option. The package is not a general-purpose Messages API client, so an app design that relies on either option does not fit it.